**Switching Claude off versus adjusting its replies**

Choosing when Claude Tag replies in a Slack channel is the job of **How Claude participates**, whose options include **Only when @-mentioned** and **Respond automatically**. An organization that wants Claude switched off there, not just tuned, uses a control outside that setting: an Owner or a Claude Tag admin can turn Claude off in channels.